**Q: My wrapper script only forwards an allowlist of env vars to Claude Code. Anything to add for the auto mode change?**

Yes. Claude Code auto mode's checks are moving to the server, and self-hosted runners should be updated before February 16, 2027. If your runner's wrapper script passes only certain environment variables to Claude Code, add `CLAUDE_CODE_AUTO_MODE_SERVER` to the list.

Also add any connection variables you copied from your repositories' Claude Code settings to the runner as part of the same update, for example `HTTPS_PROXY` or `NODE_EXTRA_CA_CERTS`, or variables for Amazon Bedrock or Google Cloud. A wrapper with a fixed list won't hand them to Claude Code otherwise. Self-hosted environments are in public beta on Team and Enterprise plans.